# Review comments on a Claude Code onboarding note

A teammate submitted this draft for a team running Claude Code 2.1.75:

```text
1. Windows admins: put policy in C:\ProgramData\ClaudeCode\managed-settings.json
2. Switch styles any time with /output-style
3. For hard problems, choose the max effort level
4. If something breaks, attach the debug log that is always written
5. Put instructions for Claude in <!-- ... --> comments in CLAUDE.md
```

**Line 1: blocking.** Claude Code 2.1.75 (March 13, 2026) removed this deprecated fallback as a breaking change. Replace it with `C:\Program Files\ClaudeCode\managed-settings.json`.

**Line 2: outdated in two ways.** Version 2.1.73 (March 11, 2026) deprecated `/output-style` and directed users to `/config`. "Any time" is also wrong, since that release fixed the output style at session start to improve prompt caching.

**Line 3: the level was removed.** Version 2.1.72 (March 10, 2026) dropped max and left low, medium, and high, shown with the symbols ○ ◐ ●. Please mention that `/effort auto` resets to the default, and that 2.1.73 made `/effort` usable while Claude is responding, as `/model` is.

**Line 4: the log may not exist.** Version 2.1.71 (March 7, 2026) updated `/debug` to switch debug logging on mid-session, because debug logs were no longer written by default. Tell readers to run `/debug` first.

**Line 5: this defeats the purpose.** Version 2.1.72 hid HTML comments from Claude when CLAUDE.md was auto-injected. The comments stayed visible when the file was opened with the Read tool. Move the instructions into ordinary text.